Being able to run agents concurrently is not a reason to do so; parallel processing should be added when it brings clear benefits. A generate-and-evaluate loop likewise earns its place only through a measurable gain in output quality. If a sequential workflow handles the use case, or a first attempt is good enough, the extra layers should be skipped. Anthropic calls starting with the simplest working pattern its best advice in the March 5, 2026 article "Common workflow patterns for AI agents—and when to use them."